# Questions and answers on elements in the civil mode of /claim-chart

**What does civil mode produce?**
In the litigation-legal plugin of Anthropic's claude-for-legal repository, the `/claim-chart` skill's civil mode sets the elements of a cause of action or affirmative defense against the evidence. The attorney receives a chart stating what evidence goes with what element, plus a gap list of what is missing.

**Where do the elements come from?**
Three paths exist. One is the template library at `references/element-templates.md`. Another is custom, where the user defines elements or pastes a jury instruction, a statute or a count from the complaint, which is parsed into numbered elements. The last is affirmative defenses.

**Are the templates authoritative?**
They are a baseline. Jurisdictions differ in their elements and pattern-instruction language, so the controlling pattern instruction or statute prevails over the library.

**Which defenses can be mapped?**
The skill's list, which is open-ended, names statute of limitations, laches, estoppel, waiver, unclean hands, release, accord and satisfaction, failure to mitigate, comparative fault, contributory negligence and assumption of risk. Defenses carry separate elements. The defendant must prove them, although for some defenses the plaintiff must negate them once raised.

**Must the user point out a local rule?**
Not for Delaware, New York or California, described by the skill as the three most common commercial fora. If one of them appears in the practice profile's `## Company profile → Core jurisdictions` or in the active matter's `matter.md`, Claude is instructed to present the state-specific formulation next to the baseline unprompted. The skill gives its reason: "The user shouldn't have to teach the skill the local rule; the skill should offer it and let the user choose."